**Cache invalidated on nearly every tool call**

A market-research agent on the Claude Messages API mixes quick database lookups with long survey-analysis jobs run as async tools. Late in a session, the developer notices the prompt cache being invalidated after almost every lookup.

The agent uses context editing's `clear_tool_uses_20250919` with its default trigger type, `input_tokens`. This edit never removes an async call's results, so large analysis results can keep the prompt above the trigger. While it stays above, each new ordinary (non-async) result can cause an older ordinary result to be cleared. Every one of those small clearings invalidates the cache.

Setting `clear_at_least` on the edit is the remedy. It makes the clearing happen in larger batches, so the agent isn't trading away its cache for the removal of a single old lookup each time a new one arrives.